A bioinformatician keeps her analysis data and workflows in the cloud and would like to reach them from the same assistant she uses for literature searches.

Anthropic's bio-research plugin, in the anthropics/knowledge-work-plugins repository, offers an optional MCP server for this. An MCP server is one of the plugin's data sources or tools, and this one is the genomics platform, written as the placeholder `~~genomics platform` in the plugin's `start` skill. It gives access to cloud analysis data and workflows.

The server is a separate installation that requires downloading a binary file. To install it, she downloads `txg-node.mcpb` from https://github.com/10XGenomics/txg-mcp/releases. The `start` skill tells Claude to mention this server during orientation as one of two optional extras, so she only needs the download if she wants that cloud access.